The same send, sized at the cap, is what Claude is told to offer as the alternative when a campaign meets the deployment's campaign budget cap. That cap is the guardrail for campaign drafting and budget work by the merchant agent in Claude Commerce Agents, as set out in the `marketing-campaigns` skill of the anthropics/commerce-agents repository.